A parking garage kiosk answers short questions such as which level has the elevators. Its developer wants Claude to skip all reasoning and is deciding among Claude Opus 5.6 (`claude-opus-5-6`), Claude Opus 5.5 (`claude-opus-5-5`), and Claude Sonnet 5.6 (`claude-sonnet-5-6`), hoping that one has an off switch.

None does. All three always use adaptive thinking, the mode where Claude determines when and how much to think, and it can't be turned off. Claude can still skip thinking by itself on a request that doesn't need it.

What the Messages API request can control is depth. The lowest of the five `effort` levels asks for the least thinking:

```json
"output_config": {"effort": "low"}
```

Thinking tokens count toward `max_tokens` on these models, so the limit needs room for the whole response. For a true off switch, Claude Haiku 5.5 (`claude-haiku-5-5`) accepts `thinking: {"type": "disabled"}` at `high` effort or below.